An interior design studio's mood-board assistant, which uses Claude through Microsoft Foundry, is about to gain several capabilities. Anthropic has already turned on its no-retention arrangement for the studio's Azure subscription, so the developer marks every planned feature as covered without looking further.

That arrangement, legacy zero data retention (Legacy ZDR), covers specific features rather than all of them. Each planned feature needs three checks:

1. Does Anthropic's feature eligibility table mark it as eligible? Legacy ZDR covers the features marked that way.
2. Does Foundry offer it? Eligibility doesn't answer this; the "Feature support on Claude in Microsoft Foundry" list does.
3. Does it fall under an exclusion listed in "What Legacy ZDR does not cover"?

The same checks apply whether the deployment is Hosted on Azure or Hosted on Anthropic.